**Am I right that the tools in the Outreach plugin for Claude are all about pulling data, fetching and searching?**

Yes. The Outreach plugin's listing in the Claude marketplace shows 15 tools, and each one fetches or searches Outreach data. They cover seven kinds of data: Kaia meetings, emails, sequences, prospects, accounts, opportunities and users. Meetings, emails and sequences have one tool apiece. Prospects, accounts, opportunities and users have three each, which accounts for the other twelve. The tool names reflect this, using verbs such as fetch, search and get, as in `fetch_kaia_meetings`, `emails_search` and `account_get_by_id`.